**I was taught to always factor logic into reusable helpers. Should my prompt for Claude Opus 4.5 encourage that too?**

Not for operations done only once. Claude Opus 4.5 and Claude Opus 4.6 already lean toward unnecessary abstractions and unrequested flexibility, so Anthropic's anti-overengineering sample prompt pushes the other way:

```text
- Abstractions: Don't create helpers, utilities, or abstractions for one-time
operations. Don't design for hypothetical future requirements. The right amount of
complexity is the minimum needed for the current task.
```

Two things are ruled out here. The first is wrapping a one-time operation in a helper, utility, or abstraction, such as a formatter class for a single log line. The second is designing for requirements that are only hypothetical, such as an adapter layer for a second database that nobody has asked for. Add this guidance if you're seeing that behavior.